How can Claude work with an application that offers a very long list of tools? The Claude API has a feature for this case, which has Claude discover tools dynamically from the catalog and load them on demand. Developers could try it as a beta from November 24, 2025, and it stopped needing a beta header on February 17, 2026. The feature is called the tool search tool.